A meditation coach app works with a key in the Simulator and proves its identity through Apple's attestation service on real iPhones. The team wrote one handler for rejected credentials, tested it in the Simulator, and found that it didn't fire on a device.

Claude for Foundation Models, the beta Swift package for Apple's Foundation Models framework on the OS 27 betas, reports authentication failures under two names. The general case is `ClaudeError.missingCredential`. With App Attest (the `.appAttest` auth mode, in which each installation proves that it is a genuine build of the registered app), the failure is `ClaudeError.attestationFailed`. An app using both modes handles both:

```swift
do {
  let response = try await session.respond(to: prompt)
  print(response.content)
} catch ClaudeError.missingCredential {
  // Prompt for a Developer API key.
} catch ClaudeError.attestationFailed {
  // Authentication failed under App Attest.
} catch {
  // Other errors.
}
```